Haiku is the lowest-cost and fastest model class in Anthropic's Claude lineup, as described in the July 24, 2026 article "Claude models explained: choosing the best model for your use case." Anthropic says Haiku models are designed for high-frequency workloads where latency and cost matter.